**My session printed about a dozen ticket IDs, but the Claude Code footer shows only a few links. Is my regex missing matches?**

Probably not; you've likely hit the badge limit. Claude Code renders at most 5 footer badges from the `footerLinksRegexes` setting, the option that creates clickable links below the input box when a pattern matches tool results or Claude's responses. When newer matches arrive, they displace the oldest badge, so IDs from earlier in the conversation drop out of the footer as later ones show up. With a dozen matching IDs, you'll still see no more than five badges at once. If you want the badges gone, running `/clear` removes them.